**`@anthropic-ai/aws-sdk` sounds like the obvious install for anything Claude on Amazon. So that's what I need for Bedrock?**

For Amazon Bedrock, install `@anthropic-ai/bedrock-sdk` instead. The two TypeScript packages target different platforms. The Bedrock package provides two clients, `AnthropicBedrockMantle` and `AnthropicBedrock`, and the second one is for the `bedrock-runtime` path. The `@anthropic-ai/aws-sdk` package serves Claude Platform on AWS, provides the `AnthropicAws` client, and is available in beta.

```bash
# Amazon Bedrock
npm install @anthropic-ai/bedrock-sdk

# Claude Platform on AWS (beta)
npm install @anthropic-ai/aws-sdk
```

Confirm which of the two platforms your team uses, then install the package that matches it.